A team building a tool that migrates large codebases runs hours-long coding jobs on Claude Fable 5. They want the follow-up model, and they need to know whether moving changes their token bill or limits.

Claude Fable 5.1, with model ID `claude-fable-5-1`, launched on September 1, 2026 as the successor to Claude Fable 5. It targets long-running agentic coding, knowledge work, and research, which matches a migration tool. Its context window is 1M tokens by default, its maximum output is 128k tokens, and adaptive thinking is always on. Pricing is $10 / $50 USD per MTok (million tokens), identical to Claude Fable 5.

Claude Mythos 5.1 (`claude-mythos-5-1`) launched the same day with the same context window, output limit, always-on adaptive thinking, and price. It is for Project Glasswing participants, so a team outside that project selects `claude-fable-5-1`.